What @Claude has stored under a workspace agent scope, the overlay covering one Slack workspace, does not pass down to a channel agent scope, the overlay for one channel inside it. Every agent scope keeps a separate, isolated store, and no inheritance links them. In the field-by-field inheritance table of the `config-guide` skill in Anthropic's claude-tag-troubleshoot plugin, the field with this never-inherited behavior is memory.